# Procedure: setting up Claude Science in a HIPAA organization

Claude Science (beta) is not HIPAA eligible, and your Business Associate Agreement (BAA) doesn't cover it, including added files and code that Claude runs on Anthropic's servers. Where it's available, an Owner may still turn it on at the organization's own risk. Keep protected health information (PHI) out of it, and grant access only to members who don't use PHI in Claude.

1. **Apply the unified HIPAA configuration if you lack it.** Members back up their Cowork and Claude Code work, and then the Primary Owner applies it. The change is irreversible. The organization loses Claude Tag, Claude Code Review, Claude Security and some other features, and zero data retention for Claude Code ends. If you have zero data retention, request the configuration from your Anthropic account team first.
2. **Decide who gets Chat and Cowork unified.** It goes to everyone with a User, Admin or Owner role, so members who should be left out need custom roles beforehand.
3. **Turn on the capabilities.** An hour or more after the configuration is applied, an Owner opens **Organization settings > Capabilities** and turns on **Cloud code execution and file creation**, followed by **Chat and Cowork unified**.
4. **Check Skills and Artifacts.** Applying the configuration can switch both off. **Skills** must be on in **Organization settings**, and **Artifacts** is needed for interactive viewers, comments and the LaTeX editor. Review what your BAA covers before turning them on.
5. **Finish set-up.** An Owner selects **Set up** in **Organization settings > Claude Science**, accepts the notice and chooses who gets access.